**Q: Where do design instructions go, and what should they cover? Claude Opus 4.6, web apps, Claude API.**

Put them in the system prompt. Anthropic's prompting guide supplies a snippet for this purpose, enclosed in `<frontend_aesthetics>` tags and meant to draw distinctive, creative front ends out of the model. It begins by telling Claude about a habit to resist:

```text
<frontend_aesthetics>
You tend to converge toward generic, "on distribution" outputs. In frontend design, this
creates what users call the "AI slop" aesthetic. Avoid this: make creative, distinctive
frontends that surprise and delight.
```

A "Focus on" list follows with four entries: typography, color and theme, motion, and backgrounds. Each entry carries its own concrete directions, such as which fonts to skip or how to stage an animation. The lines above are only the start of the snippet, which closes with `</frontend_aesthetics>`.